`deploymentMode` is a Claude Desktop profile key that, with the value `3p`, keeps the app on Claude for Government. It is required on Claude Desktop 4.16336.0 or later. Versions before that read `disableDeploymentModeChooser`, so the profile should set both keys. A Windows `.reg` file holds them like this:

```text
"disableDeploymentModeChooser"="true"
"deploymentMode"="3p"
```

Linux needs care: `deploymentMode` goes into the managed settings file only once the device runs 4.16336.0 or later, because older versions treat an unrecognized key there as an error.